Whenever Emeka wants to change which model his team's coding agent uses, he has to hunt through several files and hope he found them all. He would like to set it in one place.

His code is forked from Anthropic's archived riv2025-long-horizon-coding-agent-demo repository, where LEARNINGS.md found the model defaults out of step: `us.anthropic.claude-opus-4-6-v1` in the `Makefile` and `bedrock_entrypoint.py`, a `claude-sonnet-4-5` ID in `src/config.py`, and a `claude-opus-4-5` ID in `docker-compose.yml`.

Its recommended fix is to standardize on a single source of truth, with the `Makefile` variable `DEFAULT_MODEL` as canonical. Emeka has two routes. He can update `src/config.py` and `docker-compose.yml` so that they match the `Makefile`. Alternatively, `src/config.py` can read the value at runtime:

```python
os.environ.get("DEFAULT_MODEL")
```